A yoga teacher uploads a recorded class and wants subtitles for it, but one instruction in the text looks wrong and she wants to hear exactly what she said. With the Scriptivox plugin, she can check it without leaving the Claude chat. The chat shows the transcript together with its audio, and clicking a line plays the recording from that point. While a file is still being transcribed, the chat shows its progress. Her library of past transcripts is there too, so last month's class can be found again. For the subtitles, Scriptivox provides a subtitle editor in the chat that downloads SRT or WebVTT files, two formats for subtitle files.